`CodeExecutionTool20260521Param` is a non-beta code execution tool in the Anthropic Go SDK, and it meets a requirement of Agent Skills on the Messages API: a request with skills needs a code execution tool in `Tools`. Files that a skill generates get no special handling. Gather the `FileID` values from the code execution result blocks, then fetch each one with `client.Files.Download`.

```go
Tools: []anthropic.ToolUnionParam{
    {OfCodeExecutionTool20260521: &anthropic.CodeExecutionTool20260521Param{}},
},
```